Members of a fitness-coaching portal click a button and expect a quick tip from Claude. When a call stalls, the PHP page hangs far longer than anyone will wait, and the developer wants it to give up sooner.

By default, the Anthropic PHP SDK lets a non-streaming request run for 10 minutes before timing out. The `timeout` request option changes this, and its value is in seconds. She can set it once for all requests or on an individual call:

```php
use Anthropic\Messages\Model;
use Anthropic\RequestOptions;

$client = new Client(requestOptions: RequestOptions::with(timeout: 20));

$result = $client->messages->create(
    maxTokens: 1024,
    messages: [['role' => 'user', 'content' => 'Plan a training week']],
    model: Model::CLAUDE_OPUS_5_6,
    requestOptions: RequestOptions::with(timeout: 60),
);
```

Quick tips use the client's 20-second default, and the weekly plan shown here gets 60 seconds. Timeouts are among the errors the SDK retries, up to two times by default.